Anthropic's 2026 Agentic Coding Trends Report predicts that security knowledge will become democratized. With improved agents, it says, any engineer can deliver in-depth security reviews, hardening and monitoring, work that previously required specialized expertise. The report includes a caveat: engineers will still need to consider security and consult with specialists, although building hardened and secure applications will become easier.